**Our Linked billing back end uses JWTs from our identity provider. What audience are they supposed to have?**

It depends on the destination, and Linked billing (beta, for Claude Platform OAuth apps) has two. The first is federation, which your operator service account uses for the Claude API. That JWT needs the audience set on your federation rule, and if the rule's audience is blank, the expected value is `https://api.anthropic.com`. The second is `auth.claude.com`, where the JWT serves as the client assertion that authenticates your app, for example in the code exchange. This one must contain exactly one audience: the **Expected audience** listed on your app's **Client authentication** tab.